A Claude Code user who wants Snowflake prompts executed by Cortex Code can turn to a plugin made for that handoff. It takes those prompts from Claude Code and passes them on to Cortex Code automatically. The plugin appears in the Claude plugin marketplace on claude.com under the name Snowflake Cortex Code.